Before adding anything to Claude, a freelance social media manager wants to know exactly which jobs a tool has instructions for. Her clients need slides, replies, weekly plans, message copy, performance checks and captions.

The Claude marketplace listing for the Saypage plugin shows its skills by name, and they include these six:

- `carousel-post` plans and builds an Instagram carousel.
- `comment-replies` answers comments on the user's own Instagram posts.
- `content-calendar` plans the user's Instagram week.
- `dm-writing` writes the messages and button labels of a Saypage comment-to-DM automation.
- `funnel-review` reviews and optimizes keyword funnels that are already running.
- `instagram-caption` writes an Instagram caption.

She can match each client task to one of these names. The plugin also includes the Saypage connector, which connects to api.saypage.ai.